**Q: Can I stress-test one of my MCP server's tools from the command line with the Inspector package?**

Yes. `mcpdo`, the experimental command-line client in `@modelcontextprotocol/inspector`, has a `--load` flag on `tools/call`. Running `tools/call --load` load-tests a tool over an `mcpdo` connection, the named session that stays open after you connect to a server.

Open the connection first with `mcpdo connect my-server`, then address it with `@my-server` when you issue the `tools/call --load` command. To see the authoritative list of flags for that command, run:

```bash
mcpdo tools/call --help
```